Claude Opus 5.5 is, in Anthropic's words, the "daily driver for agentic coding and enterprise work." Anthropic names long-horizon coding, large migrations, and multi-step agents across enterprise tools and data as the work it suits. Its Claude Platform prices are $4 / MTok (per million tokens) for input and $20 / MTok for output. Prompt caching on Opus 5.5 costs $0.20 / MTok to read and $5 / MTok to write, at a 5-minute TTL (time to live).